**Planted evidence for the checkout incident**

A deploy at 11:42 followed by an error spike at 12:03 is the sequence that the mock alerts lay out in the SRE / Incident Response Agent breakout of Anthropic's `agent-sdk-workshop`. The metrics side carries a clue placed on purpose as well, an anomaly in `checkout/error_rate` within realistic-looking time-series data. The breakout produces that series through `query_metrics`.